A Claude Enterprise organization may need to know which Claude Code features are disabled under zero data retention (ZDR), or how to ask for it to be enabled. One guide answers both questions, but its scope stops at Claude Enterprise, so readers relying on the Claude API's Legacy ZDR arrangement will not find theirs explained in it. The guide is the Claude Code ZDR documentation at `code.claude.com/docs/en/zero-data-retention`.